What changed on the Claude API on February 19, 2026? Requests to two models began to fail, and a third model received a retirement date. The two retirements completed notices issued on October 28, 2025 and December 19, 2025, for Claude Sonnet 3.7 (`claude-3-7-sonnet-20250219`) and Claude Haiku 3.5 (`claude-3-5-haiku-20241022`) in that order. The new notice set April 20, 2026 as the end of service, and the model was retired on that date. It was Claude Haiku 3, whose ID is `claude-3-haiku-20240307`.